**Q: I assume that once I install Anthropic's Claude for Financial Advisors plugin, it keeps a copy of my clients' records inside it. Is that how it works?**

No. The Claude for Financial Advisors plugin holds no client data. It consists of skills written as plain instructions in Markdown and JSON. When an advisor runs one of those skills, Claude pulls what it needs from the third-party systems that are connected, using whichever connectors are live. If a system isn't connected, the skill falls back to paste or upload, so the advisor supplies the material directly.